A staff engineer is skeptical of troubleshooting rules that nobody can trace. Before trusting a claim such as "this pattern means that cause," she wants to know how often it has held.

The correlation table in the test-failures reference of Anthropic's On-Call Kit is built to show that. It holds mined "if you see X and Y, it means Z" rows under four columns: If you see, And, It usually means, and Then. Every row carries provenance, meaning how many times the pattern was seen and in which incidents. The file's fictional examples look like this:

```
(seen 3×: INC-101, INC-118, INC-131)
(seen 1×, unverified: INC-129)
```

Rows marked unverified are hypotheses, not conclusions. She can weigh each row by its count, look up the listed incidents, and treat an unverified row as something still to be tested.